**Q: Our Claude API bill is climbing. Is there a dial for cost versus quality, and am I stuck with my choice once a chat has started?**

The dial is the effort parameter. It has several levels, and choosing among them trades cost against quality. Effort also interacts with thinking, so if your requests use thinking, look at both settings when you tune spend.

You aren't locked in for the whole chat. The Claude API has two ways to change effort mid-conversation, which suits a conversation that opens with simple questions and later reaches a hard one. The levels, their cost-quality tradeoffs, the interaction with thinking and both mid-conversation methods are described at `https://platform.claude.com/docs/en/build-with-claude/effort.md`.